**Letting the first resumed character decide the join (Python)**

Once Claude has continued an interrupted Messages API text reply (Claude 4.6 and later models only), the first character of the continuation settles how the pieces fit. Whitespace or punctuation needs no separator. Anything else needs the space or line break, `gap`, that preceded the trimmed word. If no continuation arrived, the full pre-interruption text, `partial`, stands as the reply. In Python the deciding check is on `rest[0]`, where `rest` holds the continuation and `saved` holds `partial` minus its final word.

```python
if not rest:
    reply = partial  # nothing new arrived
elif rest[0].isspace() or rest[0] in ".,;:!?)":
    reply = saved + rest  # no separator
else:
    reply = saved + gap + rest  # restore the gap
```